For a product launch, Samir gave one developer a special monthly allowance. The launch is over, and he wants to confirm he has the right entry before he removes it.

Each spend cap on a Claude apps gateway has an ID that starts with `spl_`, and the gateway's admin API has two endpoints that take it. `GET /v1/organizations/spend_limits/{id}` fetches that one cap, and `DELETE /v1/organizations/spend_limits/{id}` removes it. With the ID stored in `$CAP_ID`:

```bash
curl -sS "https://claude-gateway.internal.example.com/v1/organizations/spend_limits/$CAP_ID" \
  -H "x-api-key: $GATEWAY_ADMIN_WRITE_KEY"

curl -sS -X DELETE "https://claude-gateway.internal.example.com/v1/organizations/spend_limits/$CAP_ID" \
  -H "x-api-key: $GATEWAY_ADMIN_WRITE_KEY"
```

The delete returns `{type: "spend_limit_deleted", id}`. A key from `admin.read_keys` allows only `GET`, so deleting takes full access, such as a key from `admin.write_keys`. With the per-user override gone, the developer's monthly cap resolves from group caps, then the org default, then unlimited.